`mismatch_class` and `contradicted_by` are two nullable columns on every entity tab of the claude-for-manufacturing consolidated dataset. `mismatch_class` is an integer from 1 to 8, with the classes defined in the `data-consolidate` skill's `mismatch-classes.md`, and it is null when the row is matched. `contradicted_by` is set on a class 6 row only. It names the source and record showing that the missing activity happened, for example `quality_ncrs.csv NCR-2026-0141`, and is null otherwise.